**Getting direct messages through to Claude Code from Telegram**

Telegram bots take direct messages right away, so the Claude Code Telegram plugin needs none of the server invitation that Discord requires. The user does have to be linked to the bot, and pairing looks up the user ID so that no numeric ID has to be handled. A DM to the bot returns a code of 6 characters. Once that code is submitted in the Claude Code session, the following DM goes to the assistant. The command that submits it is:

```
/telegram:access pair <code>
```